Permission policies in Claude Managed Agents govern what happens when the agent calls a tool. With `always_allow` the call runs automatically, with `always_ask` it waits for your approval, and with `auto` the server evaluates it. They cover the agent toolset (the built-in tools), MCP toolsets (tools from connected MCP servers) and custom tools. Custom tools carry a catch: your application is what executes them, so acting on the policy's outcome is your application's job. A policy is written as an object with a `type`:

```json
"permission_policy": { "type": "always_ask" }
```